An online course platform splits lecture transcripts into chapters with the Claude API. While comparing setups, the developer ran some tests with four parallel requests and others with twenty, depending on how much time was left in the day. Now he also wants to try packing several transcripts into each request.

A measured latency search (many latency changes weighed on an eval) treats these as two cases. For ordinary comparisons, total concurrency is settled with the decision rules, before the first comparison, and stays fixed for the whole search, so he picks one level and keeps it. The exception applies where concurrency or items per request is itself the lever being tested. Packing transcripts together is that case, so he times the whole chaptering job from start to finish at production's concurrency instead.